**Q: I maintain build scripts for .NET, Go, PHP, and Ruby apps, and all four are about to call Claude Models on Google Cloud (Anthropic managed). What should each one pull in?**

These commands install the offering's SDK client, which is in beta.

C#:

```bash
dotnet add package Anthropic.GoogleCloud
```

Go:

```bash
go get github.com/anthropics/anthropic-sdk-go/v2/googlecloud
```

PHP:

```bash
composer require anthropic-ai/sdk google/auth
```

Ruby:

```bash
gem install anthropic googleauth
```

The C# and Go commands name one package each. PHP and Ruby name two: the Anthropic SDK plus `google/auth` in PHP or `googleauth` in Ruby. In code, the client is `AnthropicGoogleCloudClient` in C#, `googlecloud.NewClient()` in Go, `Anthropic\GoogleCloud\Client` in PHP, and `Anthropic::GoogleCloudClient` in Ruby.